A university lab's research software developer, Amara, wants to distinguish an agent's tool-by-tool settings from its baseline tool settings. She is unsure where each lives when Terraform reads the agent.

Both are under `tools.agent_toolset_20260401` in the `anthropic_beta_agent` data source of the Anthropic Terraform provider, the public beta provider that manages Claude Managed Agents resources as code. That nested schema has two read-only attributes:

```
tools.agent_toolset_20260401.configs         (Attributes List)
tools.agent_toolset_20260401.default_config  (Attributes)
```

`configs` is a list whose nested attributes are named after individual tools, such as `bash` and `edit`. `default_config` is the resolved default configuration for agent tools. The types differ: `configs` is an Attributes List, whereas `default_config` is plain Attributes. Amara reads `configs` for individual tools and `default_config` for the defaults.